**We set sshHostSandboxUnavailable to refuse last week, but some sandbox failure events have no refuse_set. Bug?**

Not necessarily. On Claude Desktop's `desktop_ssh_sandbox_check_failed` event, `refuse_set` is `true` only when Claude Desktop sent the `refuse` requirement along with the start of that SSH session. In every other case the attribute is left off. Two such cases can occur with the key set: a session that goes through a launcher on the host that locates Claude Code itself, and a process that started before you set `sshHostSandboxUnavailable`. Events where `refuse_set` is `true` point to sessions that started under `refuse` and run without a confirmed sandbox.